# How to open a pull request or merge request in a Claude Code worktree

These steps start Claude Code in a separate working directory (a git worktree) that branches from a pull request or merge request.

**1. Prepare authentication.** The fetch can't prompt you. If git or ssh would ask for a password, a key passphrase, or confirmation of a new SSH host, Claude Code exits with `Error creating worktree: Failed to fetch PR/MR #<number>`. Load your key into `ssh-agent`, which does work, and run `git fetch` once by hand to record a new host.

**2. Pass the reference to `--worktree`.** Three forms are accepted: the number prefixed with `#`, a GitHub pull request URL, or a GitLab merge request URL such as `https://gitlab.com/group/repo/-/merge_requests/123`.

```bash
claude --worktree "#1234"
```

Keep the quotes. Without them, your shell can read `#` as the start of a comment.

**3. Know which ref is fetched.** Claude Code fetches the change's head commit from `origin`. The host and repository in a URL are ignored, and the host of `origin` determines the path:

| Host of `origin` | Fetch path |
|---|---|
| github.com | `pull/<number>/head` |
| gitlab.com | `merge-requests/<number>/head` |
| GitHub Enterprise, self-managed GitLab, or any other host | `pull/` for a pull request URL, `merge-requests/` for a merge request URL, whichever exists for a `#` number |

On hosts in the last row, both refs may exist at different commits for one `#` number. Follow the `Cannot use PR/MR #<number>` message in that case.

**4. Find the directory.** The worktree is at `.claude/worktrees/pr-<number>`, so the command above produces `.claude/worktrees/pr-1234`.